**The Meta VR plugin for Horizon OS development**

Meta VR is a plugin in the Claude marketplace. It supplies agent skills for developers who build for Meta VR and Horizon OS. Its listing says that it helps a coding agent in these areas: debugging Meta VR apps, analyzing performance, setting up projects, working in Unity and WebXR workflows, integrating the Spatial SDK and the Platform SDK, running store submission checks, and handling metavr device workflows.

The plugin contains a component called Metavr, which runs on the user's own computer. Alongside it are named skills, among them `hz-android-2d-porting`, `hz-api-upgrade`, `hz-immersive-designer`, `hz-iwsdk-webxr`, `hz-metavrx-layout-sdk` and `hz-metavrx-ui-set`. Each has its own description of what it covers.

Two of these skills show how far apart the plugin's subjects can be. The first, `hz-api-upgrade`, deals with SDK versions. It moves Meta VR apps to newer versions of the Horizon OS SDK and draws on migration guides, replacements for deprecated APIs and a changelog. The listing recommends it for updating an SDK version or for fixing warnings about deprecated APIs.

The second, `hz-immersive-designer`, deals with how an experience feels to the person using it. It guides the design of VR/MR (virtual and mixed reality) experiences for Meta VR and Horizon OS that are comfortable and intuitive. Its subjects are comfort guidelines, interaction patterns, spatial layout and accessibility, and a UX design review is one of the occasions on which the listing says to use it.